**Telling Claude which channel to use for reports**

While a slow call is still running under async tools on the Claude Messages API, Claude may report on a finished call and then call `wait` to pause for the other result. To route that report to the user, the system prompt should say two things: send such reports through the messaging tool, and answer in ordinary text whenever no call is running. The messaging tool itself, for example one named `send_to_user`, belongs in the `tools` list from the conversation's first request. The wait tool follows the same timing rule.